About 10–20 documents per state is the target for the state Medicaid policy crawl, and exhaustive crawling is ruled out. When an index page turns out to be a hub of per-specialty sub-pages, only 2–3 get followed for their PDF links, chosen for relevance to the detectors among Transportation/NEMT, Personal Care/HCBS, Physician, Pharmacy and DME. These limits are written in `state-policy/CRAWL.md`, part of the fraud-detection skill in Anthropic's healthcare plugin (repository anthropics/healthcare).